REVIEW.md in anthropics/anthropic-cli, the repository of the `ant` CLI, tells reviewers not to report a missing runtime check of an API response, a missing runtime type check of input the caller's types cover, or missing client-side validation. They also should not suggest one as an idiom or for robustness. Two exceptions apply: a value that decides a security or permission question, and reading into an error body that may not be an object, where the read would otherwise throw, with its fields still passing through as-is. What an application can do to its own process, credentials or telemetry is also not reported.